PaperOffice states on its Claude marketplace listing that documents are stored in one of two places. The first is PaperOffice's own EU data center. The second is the customer's own NAS (network-attached storage) or server, an option it labels BYOS. The company also says that it holds ISO 27001 and SOC 2 Type II.